**Questions from deploying the Claude Agent SDK for TypeScript**

*Can a browser client use Server-Sent Events instead of a WebSocket?*
Yes. Version 0.3.169 added `sse`, typed as `SSEOptions`, to `BrowserQueryOptions` as an alternative to `websocket`.

*Why does the remote CLI send the browser no follow-up suggestions?*
It has to be opted in. Pass the `promptSuggestions` option to the Browser SDK's `query()`; the option arrived in 0.3.193.

*The native binary is on disk, so why does spawning it fail?*
The binary and the host may use different C libraries, with a musl binary on a glibc host being the likely mismatch. From 0.3.178 the spawn failure explained this cause and suggested `options.pathToClaudeCodeExecutable` as the setting to use.

*How can hook logs be joined with OpenTelemetry data?*
Record `prompt_id` from the hook's input payload. Version 0.3.196 added the field so that hook events can be correlated with OpenTelemetry prompt-level events.

*How does an app tell that a rate limit requires credits?*
Inspect `SDKRateLimitInfo`, the SDK's rate-limit information type. Version 0.3.181 gave it `errorCode`, `canUserPurchaseCredits` and `hasChargeableSavedPaymentMethod` for detecting credits-required limits.

*Where do per-model weekly limits appear?*
Version 0.3.191 added them in two places. `SDKRateLimitInfo.rateLimitType` gained the value `seven_day_overage_included`, and the usage response gained a `model_scoped` array describing per-model weekly limit windows with their utilization and reset times.